**Flat versus steep**

A flat curve and a steep curve are two outcomes of a Claude API effort sweep, which compares `output_config.effort` levels on one sample of requests. Flat means the lower setting does the workload's work, so it is sufficient. Steep means the higher setting is earning its cost, and the sweep has turned that belief into a measured number for this workload.